**An upgrade that fails on leftover fields**

A QA team for a photo editor changed their tool's `type` to `computer_toolset_20260801` and kept the old fields for name and screen size. Now the Claude API answers every request with `invalid_request_error`.

The computer use toolset entry rejects five parameters from earlier tool versions, and including any one of them triggers that error. Each has a reason to be gone:

* `name` is rejected because the toolset version fixes the names of its member tools, the individual actions such as `screenshot`.
* `display_width_px`, `display_height_px` and `display_number` are rejected because coordinates always refer to the pixel space of the screenshots the application returns.
* `enable_zoom` is rejected because zoom is now a member tool, controlled through `configs`.

The team deletes those fields, which leaves a valid minimal entry:

```json
{ "type": "computer_toolset_20260801" }
```

To turn zoom off, they would add `"configs": {"zoom": {"enabled": false}}`.